**Q: OpenText SDP: read-only, or can it write too?**

It can write too. The Claude marketplace listing for OpenText SDP, the official Model Context Protocol (MCP) server for OpenText delivery products, says that once the server is enabled, your AI tools get real-time read and write access. That access covers three things: your backlog, your work items, and your delivery data. The condition is that the server must be enabled first. The listing also states that every action respects the user's existing workspace permissions, so reads and writes made through OpenText SDP are subject to the permissions that the user already has in the workspace.